**Anthropic C# SDK 12.28.0: new models and fallbacks**

Version 12.28.0 of the Anthropic C# SDK, released on 2026-06-09, added support for the models `claude-mythos-5` and `claude-fable-5`, together with server-side fallbacks on refusal. The release also covered API providers that do not support server-side fallbacks: for them, the C# client gained fallbacks middleware that runs on the client side. Both kinds of fallback therefore arrived in one version.